**Surely setting `keep` low enough and `clear_tool_inputs` to true will flush out tool calls I answered as running?**

It won't. In the Claude API's tool result clearing strategy, `clear_tool_uses_20250919`, a tool call that you answered with `status: "running"` is out of reach of every configuration option. Lowering `keep`, lowering `trigger`, turning on `clear_tool_inputs` or adjusting `clear_at_least` leaves such a call in the context, and the results of that call stay as well. You also don't have to name the tool in `exclude_tools` for this protection to hold. Those options govern your other tool interactions, which the API removes oldest first. The strategy is part of context editing, which is in beta and is enabled with the `context-management-2025-06-27` header.